Rocket Money's Rowan team, which builds the company's Claude-based financial agent, named a single discipline for the agent's rollout: staying focused rather than saying yes to everything. The team made the point as Rowan, which users reach by text message, was beginning a phased private rollout to its first paying users, according to Anthropic's case study on Rocket Money.